# Questions and Answers on the doc-coauthoring Skill

**What is it, and where is it kept?**
The doc-coauthoring skill is a set of instructions for Claude at `skills/doc-coauthoring/SKILL.md` in Anthropic's GitHub repository anthropics/skills. It walks users through a structured workflow for co-authoring structured content such as technical specs, proposals, decision docs and documentation. According to its description, the workflow helps users efficiently transfer context, refine content through iteration and verify that the doc works for readers.

**How is the work divided?**
There are three stages, with Claude told to act as an active guide throughout. In Context Gathering, the user supplies all relevant context and Claude asks clarifying questions. Refinement & Structure builds each section iteratively by brainstorming and editing. Reader Testing gives the doc to a fresh Claude that has no context, so that blind spots are caught before others read it.

**What is the first stage for?**
Context Gathering exists to close the gap between the user's knowledge and Claude's, which enables smart guidance later in the workflow.

**Does Claude look up unfamiliar names on its own?**
The skill tells it to ask first. When the user mentions an unknown entity or project during Context Gathering, Claude asks whether connected tools should be searched to learn more, and it holds off until the user confirms.

**When is Context Gathering finished?**
The skill's test is the quality of Claude's questions. Context is sufficient once they show understanding, which means that edge cases and trade-offs can be asked about without the basics being explained. At that point Claude asks whether the user wants to add more context or move on to drafting. The user may keep adding, and Stage 2 starts when they are ready.